**Pointing readers to the exact passage in a cited PDF**

An app that wants to show the precise lines Claude relied on in a PDF has some extra work to do. It can search the page contents for the cited text that came back with the response, using a third-party library, and then mark what it finds. This step is needed because of how the Claude API locates PDF citations: it gives page numbers and no finer position. The Claude Cookbook citations notebook uses PyMuPDF in Python for the matching.